Everything worked in the sandbox project, yet a campsite-reservation assistant written in Ruby gets 403 on every call after being pointed at a freshly created production project. The developer begins rereading request bodies for mistakes.

With Claude Models on Google Cloud (Anthropic managed), a 403 can come from Google, so the project's setup is the place to look first. Two questions cover it:

1. Is `claude.googleapis.com` enabled on this project?
2. Does the calling identity hold `roles/claude.user` or `roles/claude.admin`?

The second has a stricter form for organization-level routes, the paths starting `/v1/organizations/`: those need `roles/claude.admin`, and `roles/claude.user` isn't enough.

Both checks concern the project being called, so passing them in the sandbox says nothing about production. If both are fine there too, the error is diagnosed as an ordinary Claude API 403 Forbidden.